`voyage-4-nano`, hosted on Hugging Face at `voyageai/voyage-4-nano`, is the open-weight member of Voyage AI by MongoDB's latest text embedding generation. The license is Apache 2.0, and you download the model and run it yourself. It cannot be reached through the Atlas Embedding and Reranking API. Watch the vector size when pairing it with a Claude application: the default is 2048 dimensions (256, 512, and 1024 are also available), whereas the other latest-generation Voyage AI text models default to 1024.